# Routing guide: where to take a Claude API data retention request

Questions about data handling on the Claude API go to different people. In this guide, Legacy ZDR means legacy zero data retention, BAA means business associate agreement, and PHI means protected health information.

| What you need | Where to go |
| --- | --- |
| Confirmation that your organization has Legacy ZDR | Your contract terms, or your Anthropic account representative |
| Deletion options for data from a feature that is not ZDR eligible | Your Anthropic account representative |
| HIPAA readiness under Anthropic's standard BAA | An organization admin, in the Claude Console |
| HIPAA readiness under a negotiated BAA | The Anthropic sales team |

**The Console route.** In an eligible organization, an admin opens the Data privacy page at `platform.claude.com/data-controls/privacy`, reviews the standard BAA and executes it. If the page won't open for you, or the option isn't visible, ask an organization admin to enable HIPAA readiness.

**A request you can skip.** An organization that handles PHI and has HIPAA readiness enabled doesn't also need ZDR. HIPAA-ready API access was designed as an alternative to ZDR for such organizations. It opens the supported API features while maintaining the privacy and security protections that HIPAA requires.

**A decision to make first.** HIPAA readiness is enforced at the organization level. Workloads that don't require it might receive a `400` error if they run in a HIPAA-enabled organization, so HIPAA and non-HIPAA workloads can't share one organization. Put the workloads that don't require HIPAA readiness in a separate organization.